**I silenced a `ValueError` by adding my own `timeout` to the Anthropic client. So my long non-streaming Claude request is safe now, right?**

Not necessarily. The Anthropic Python SDK raises that `ValueError` when it expects a non-streaming request to take longer than approximately 10 minutes. Two things disable the error: passing `stream=True`, or overriding the `timeout` option at the client or request level. Your change did the second.

Removing the error doesn't change what the timeout does. When the expected latency of a non-streaming request is longer than its timeout, the client ends the connection and retries without having received a response. A `timeout` shorter than the work needs therefore swaps an early error for dropped attempts. For requests of this length, consider the streaming Messages API.